To try Claude for Outlook alone before rolling it out, an administrator deploying from the manifest file can assign the add-in to just themselves for testing. The same step, choosing the deployment scope, also offers specific people, specific groups, or the entire organization. Selecting Finish deployment in the Microsoft 365 Admin Center does not end the setup, because the administrator must still complete the Microsoft Graph admin consent step.